**Q: My teammates are on a mix of Macs, Linux boxes and Windows laptops. I'm curious how a Claude Agent SDK for Python release covers all of us when there's a CLI inside the package. What does a release actually build?**

The release workflow, `.github/workflows/publish.yml`, builds platform-specific wheels for macOS, Linux and Windows. A wheel is Python's installable package format, and each of these wheels carries the Claude Code CLI version that the maintainer specified in the workflow's `claude_code_version` input. Alongside the wheels, the workflow builds a source distribution. It then publishes all of those artifacts to PyPI, so each of the three operating systems your team uses has its own wheel with the CLI bundled.